Why did a status feed lose its longer messages after an upgrade to Claude Sonnet 5.6? The notes a model writes between tool calls changed location. Claude Sonnet 5, Sonnet 4.6, Sonnet 4.5, Sonnet 4, Haiku 5.5 and Haiku 4.5 deliver them as `text` blocks in the Messages API. A feed built on Claude Sonnet 5.5 with `between_tools` thinking is affected as well. On Sonnet 5.6, once such a progress update exceeds a sentence or two, it is delivered inside a `thinking` block, and that block is empty by default.